New to a camera-rental company, an engineer is reading the support bot's logs and cannot tell whether two lookups before any drafted reply are normal.

Anthropic's customer service example for the Claude memory tool, which runs on Claude 4 and later models, shows the same rhythm. The user writes, "Help me respond to this customer service ticket." Claude says it will check its memory for previous context and calls `view` on `/memories`. The application returns a listing with two files, `customer_service_guidelines.xml` and `refund_policies.xml`. Claude then views `/memories/customer_service_guidelines.xml`, which includes rules such as addressing customers by their first name and using empathetic language. With those in hand, Claude answers, "Based on your customer service guidelines, I can help you craft a response," and asks for the ticket details.

A listing followed by a file read matches that sequence, and the company's application serves both from its own storage.